**`401` and `403` in `axt-verify`: status `2` or status `1`**

`401` and `403` responses lead to different exit statuses in `axt-verify`, Anthropic's verifier for the Access Transparency transparency log (beta), depending on when they occur. If the API rejects the key before any checkpoint has verified, the tool exits `2`, a usage or configuration error. If an inclusion proof is refused for an event that the Activity Feed served you, it exits `1`, a verification failure. A `400` on such a proof request also gives `1`.